Siddharth Nunez once added a rule letting `Monitor` commands run without asking, and his repository hides untracked files from `git status`. Now that he works in Claude Code's auto mode, he asks whether either setting weakens its review.

Claude Code 2.1.236 addressed both. While auto mode is active, `Monitor` allow rules are set aside, so Monitor commands are reviewed the same way Bash commands are. Siddharth's old rule no longer lets them skip that review in auto mode.

The second improvement concerns the git status check that auto mode performs. A repository with this setting can no longer fool the check into reporting a clean tree:

```
status.showUntrackedFiles=no
```

Siddharth needs no configuration change; both behaviors come with updating to 2.1.236.